"Use a different number" is the option for correcting a phone number while setting up two-step verification by text message on a Claude account, the feature that texts a six-digit code at sign-in. Setup happens at claude.ai in a web browser under Settings > Account, and the number being texted appears above the code box. If no code arrives, the user checks that displayed number, clicks "Use a different number" if it needs fixing, and enters it again.